When a request from a Claude Enterprise admin program comes back as `403 Forbidden` with a message naming the scopes that the endpoint accepts, the key lacks a scope that the endpoint needs. Adding it to the existing key isn't possible. This is why creating an Enterprise Admin API key in claude.ai begins with writing out the full set of scopes that the program will use, before you open the API settings page.